**A local test gateway that keeps asking**

While building her company's deployment, an infrastructure engineer tests against a development gateway on her own machine over plain HTTP. After every sign-in, Claude Code asks her to approve the same delivered settings, and she suspects a bug.

It is intended behavior. For a Claude apps gateway sign-in, Claude Code normally stores one approval per gateway. The security approval dialog, which guards delivered settings such as hooks and shell commands, then returns only when:

- the settings that require approval change,
- the user signs in to a different gateway, or
- the user accepts a new certificate for the same gateway.

A loopback development gateway reached over plain HTTP is the exception. Claude Code saves no approval for it, so the dialog shows after each sign-in. She should also expect users to be asked again after they accept a new gateway certificate.